LEARNINGS.md in Anthropic's archived riv2025-long-horizon-coding-agent-demo repository summarizes the GitHub repository variables required for all of the project's workflows to work. `AWS_REGION` is used by all 5 workflows. `AGENTCORE_AGENT_ID` and `AWS_ACCOUNT_ID` are used by `agent-builder.yml` and `stop-agent-on-close.yml`, while `AUTHORIZED_APPROVERS` is used by `issue-poller.yml`. The `deploy-preview.yml` workflow needs `APP_CDK_STACK_NAME` and four values taken from CDK outputs: `SCREENSHOTS_BUCKET_NAME`, `PREVIEWS_BUCKET_NAME`, `PREVIEWS_CDN_DOMAIN` and `PREVIEWS_DISTRIBUTION_ID`.